MCP Task support in Claude Managed Agents (beta) lets an MCP server run a call past the usual time limit for an MCP tool, staying open for up to 24 hours. The agent can do other work meanwhile, and the script receives the result when the task ends. There are requirements on both sides. The session must have async tools, and the MCP server must support the MCP Tasks extension and protocol version `2026-07-28`. Which calls become MCP Tasks is determined by the MCP server.